A two-person consultancy hosts its Claude Code cloud sessions on one server with Docker Compose. One partner suspects that the container is quietly bouncing, and he considers writing his own delay logic around it.

Docker already provides the delay. For a runner in a Claude Code self-hosted environment (public beta, Team and Enterprise plans) on Docker or Docker Compose, the setting `restart: always` makes Docker wait longer before each restart of a container that keeps exiting, up to a ceiling.

To test his suspicion, he can read how many times Docker has restarted the container, replacing `<container>` with its name:

```bash
docker inspect --format '{{.RestartCount}}' <container>
```

A number that keeps climbing means Docker keeps restarting the runner. If it exits seconds after each start, he should read the container logs for the `[runner:fatal]` or `error:` line that explains why.